SEP-1686, the Model Context Protocol (MCP) tasks proposal created 2025-10-20, avoided capability declarations for tasks partly to keep per-request flexibility. It observed that a server might support tasks on some request types but not on others, and that support might vary with runtime conditions such as resource availability or load. Requiring granular declarations for each request type would, in its view, significantly complicate the protocol without substantial benefit. The proposal is preserved as a historical record of the design as accepted.